**Am I right that Hermoso's review skill in Claude covers both people asking to join a campaign and posts that need a decision?**

Yes, both. The skill is named `review-campaign-posts`, and it belongs to the Hermoso Creators & Affiliates plugin in the Claude marketplace. Its job is reviewing what creators submitted to a Hermoso creator campaign, meaning a campaign where a brand pays creators for posts. The review includes the creators who are waiting to join, and it includes the posts that are waiting for a decision. For those pending posts, it shows the views, likes and comments that each platform reports.